Lena builds a command-line tool. Her Claude Code session began with a long debugging stretch that ended a while ago, and now only the new `--version` flag matters to her. Last week she freed up space with a bare `/compact`, the command that summarizes the conversation, makes the summary the new context and deletes the old messages. A detail she needed got lost, and Claude wandered off course.

Anything written after `/compact` shapes what the summary keeps, so Lena should state her priority on the same line:

```
/compact Focus on the --version flag implementation
```

The instruction tells Claude how to summarize, pointing the summary at the flag work instead of the finished debugging. Because compaction can drop something important, directing it this way is better than running `/compact` on its own.